"Still functional but no longer recommended" is what the status Deprecated means for a model on the Claude API. One model in that state is Claude Opus 4.5. It entered deprecation on November 23, 2026, almost a year after it came out on November 24, 2025. Deprecation and retirement are separate steps: the retirement of Claude Opus 4.5 falls about two months later, on January 22, 2027.